Hana wrote a mod for Claude Code that used a catch-all hook to change what the engine offers. After an update, her catch-all seemed to watch events but change nothing.

In Claude Code 2.1.323, the rules for mods hooking `engine.create` changed. A `*` hook, a namespace hook or a negated hook on `engine.create` now only observes. To add or withhold a `$` noun, the mod has to hook `engine.create` by name. Hana's `*` hook explains what she saw, and she rewrites it to name `engine.create` directly.

She should also check the mod with:

```
claude plugin validate
```

Since the same release, this command fails a mod whose `engine.create` hook isn't written in the one accepted form. Mods that are already installed keep loading.